Limiting how many pages Claude retrieves in one turn is a way to reduce exfiltration risk from the web fetch tool on the Claude Messages API. The limit should not be treated as absolute by applications that use Resumable Messages, which are in beta, because resuming a turn with a resumption token can push the count past it. The web fetch parameter that holds this per-turn limit is `max_uses`.